To learn why a Claude API request was refused, a Go program first detects the refusal and then reads its category and explanation. Detection is a comparison of `resp.StopReason` with the constant `anthropic.StopReasonRefusal`. On a match, the Anthropic Go SDK response carries structured information about the refusal in `resp.StopDetails`.

```go
if resp.StopReason == anthropic.StopReasonRefusal {
    fmt.Println(resp.StopDetails.Category, resp.StopDetails.Explanation)
}
```